# Worked example: investigating a failed Office agent turn

An analyst reports that a request to the Office agent in Excel failed. The organization exports traces to a custom OpenTelemetry collector, and the administrator works from those traces. The steps apply to Claude Enterprise organizations and to direct-provider deployments on Amazon Bedrock, Google Vertex AI or a gateway.

**Find the turn.** Each turn has one root span, `agent.query`. The administrator searches by `document.url`, the URL of the open workbook, and confirms the match by reading `user.message`, which holds up to the first 4000 characters of the prompt.

**Confirm the failure.** Two attributes are present on `agent.query` on failure. `error.name` gives the exception class name, and `agent.query_phase` gives the phase at which the query failed.

**Record the environment.** From the same span the administrator notes `session.id`, `agent.selected_model`, `office.version` (the Office build number) and `office.platform`, which is one of PC, Mac, OfficeOnline, iOS, Android or Universal. Comparing these across several failed turns shows whether they cluster on one platform or build.

**Inspect the model calls.** The children of the root include one `agent.stream` span, SpanKind CLIENT, for every API call to Claude. For each, the administrator reads `model`, `agent.message_count` (messages in the conversation at stream start) and `stop_reason`, which can be end_turn, tool_use, max_tokens or another value. If `stop_reason` is max_tokens, the next things to compare are the requested `max_tokens` and the billed `output_tokens`. The span also reports `input_tokens`, plus `cache_read_tokens` and `cache_creation_tokens` when the provider returns them.

**Prepare the support case.** The administrator copies `request_id` from the relevant stream span. It is the Anthropic API request-id header, usable for support correlation.